A freelance sysadmin wants a quick terminal check of which Slack channels a client has set up for Claude, before writing any code. She habitually adds `-d` for parameters and wonders how that fits a GET request. This curl command calls the beta Claude Tag List Slack Channels endpoint of the Claude API:

```bash
curl -G https://api.anthropic.com/v1/organizations/claude_tag/slack_channels \
    -H 'anthropic-version: 2026-10-21' \
    -H 'anthropic-beta: experimental-claude-tag-2026-10-21' \
    -H "Authorization: Bearer $ANTHROPIC_API_KEY" \
    -d 'slack_workspace_id=slack_workspace_id'
```

The `-G` flag makes curl send the `-d` value as a query parameter. She replaces the placeholder after the equals sign with Slack's identifier for the workspace, such as `T0123ABCD`, and sets `ANTHROPIC_API_KEY` in her shell so that it is sent as the bearer token. The version header is `2026-10-21`, and the beta header is `experimental-claude-tag-2026-10-21`.